A mentor at a university startup program keeps hearing the same question from student teams. They know that Claude is available through several products, but they are unsure which one to open for their current work, and whether the answer changes as a company matures.

She can point them to "The founder's playbook: Building an AI-native startup," which Anthropic published on May 14, 2026. It includes a product matrix for when and how to use three products: Chat, Claude Cowork, and Claude Code. The matrix covers each stage of the startup journey, and the playbook defines those stages as Idea, MVP, Launch, and Scale. Because the matrix is organized by stage, a team still testing an idea and a team preparing to launch can each look up the guidance for their own position.